**Minutes: planning acceptance of the Platform Zero Data Retention terms**

*Attending: platform lead, cloud admin, backend engineer. Subject: offering zero data retention (ZDR) to our customers ("end customers") on Claude.*

**1. Why we need to accept.** The engineer asked for Anthropic's eligibility list so that matching can begin. The lead explained that a company gets the list only after accepting the terms. The person who accepts is an admin of the organization that creates the user profiles, working under **Programs** in the Verification Portal.

**2. Timing.** The admin offered to accept today. The lead declined, since early acceptance can give ZDR to ineligible end customers. We plan to offer ZDR from two organizations, one on Claude Platform on AWS and one on Claude Models on Google Cloud (Anthropic managed). Traffic must be separated in both before acceptance, because accepting in one linked organization can also switch on ZDR in the others. If ours aren't linked, we accept in each.

**3. Getting to the portal.** For AWS, the admin signs in to the Claude Console from AWS with the **Admin** role. For the Anthropic-managed Google Cloud organization, the admin opens the Claude Console from Google Cloud. In both cases the next step is **Open Verification Portal** on the Grants or Programs page, https://platform.claude.com/settings/grants.

**4. Future Google-managed work.** If we add Claude Models on Google Cloud (Google managed) and the portal shows no terms, a project might first need linking for **Customer use**. We ask the Anthropic account team which project before continuing.

**Actions:** engineer to finish traffic separation in both organizations; admin to find out whether they are linked.